Lockfiles are being audited at a drone-photography marketplace before its booking agent gains approval rules for actions that the company's servers carry out. The TypeScript web service pins SDK 1.15.0, and the developer wonders whether that is recent enough.

It falls short. In Claude Managed Agents (beta), each custom tool call carries an outcome of `allow`, `ask` or `deny`, and the SDK tool runners and environment workers act on it starting with these versions:

| SDK | Minimum version |
| --- | --- |
| Python | 2.16.0 |
| TypeScript | 1.16.0 |
| Go | 2.17.0 |

Older runners and workers can run denied calls, so the upgrade comes before any `permission_policy` is added to a custom tool. One job stays with the web service after upgrading: it still sends the confirmation for each `ask` call.